**Exempting MCP servers and other processes from Claude Code's memory cap**

*Q: Can I keep MCP and language servers out of `CLAUDE_CODE_TOOL_MEMORY_LIMIT` while capping everything else?*

Yes, with Claude Code v2.1.246 or later on Linux or WSL:

```bash
export CLAUDE_CODE_TOOL_MEMORY_CGROUP_EXCLUDE=mcp,lsp
```

Kinds in this comma-separated list are exempt, and every unlisted kind is capped, apart from permission-gating hooks and the MCP servers they call. The names are `mcp` (local MCP servers), `lsp` (language servers), `hooks` (hook commands), `plugin` (commands plugins run), `helper` (Claude Code's own helper commands, like `git`), and `agent` (child Claude Code processes, like teammates).

Two special values exist: `none` caps every kind, while `all-new` limits the cap to Bash, PowerShell, and Monitor commands. Unrecognized names are ignored.